**`getResource()` and the `RequestOptions` getters in Java SDK v3**

`getResource()` on `FoundryBackend` is named `resource()` in v3 of the Claude API Java SDK, and it returns an `Optional`. Five getters on `RequestOptions` change likewise: `getResponseValidation()`, `getTimeout()`, `getFollowRedirects()`, `getFallbackState()`, and `getOpenTelemetry()` become `responseValidation()`, `timeout()`, `followRedirects()`, `fallbackState()`, and `openTelemetry()`. In v2 each returned the value itself, or `null` when there was none.

```java
// Before
String resource = backend.getResource();

// After
Optional<String> resource = backend.resource();
```